Assets, files, XML and comments each have a set of tools in one Claude marketplace plugin for motion graphics. Comments are covered by three tools, `create_comment`, `list_comment_threads` and `resolve_comment_thread`, and XML by another three, `read_xml`, `write_xml` and `edit_xml`. Files get four (`create_file`, `list_files`, `rename_file`, `delete_file`), as do assets (`create_assets`, `list_assets`, `rename_asset`, `delete_asset`). These four groups belong to the Stewdio plugin.